**New to this. What exactly is a "tool function" for Claude? Some special kind of plugin?**

Nothing special is involved: a tool function is a plain function that you write yourself. In the Claude with Amazon Bedrock course, tool functions are ordinary Python. One gets executed when Claude decides it needs additional information to help the user. Claude then receives the result and uses it to formulate its response.

This one supplies the current date and time:

```python
from datetime import datetime, timedelta

def get_current_datetime(date_format="%Y-%m-%d %H:%M:%S"):
    return datetime.now().strftime(date_format)
```

The function needs a companion piece, a JSON Schema, which describes it to Claude. Your server runs the function when Claude requests it and provides the result back.